**`provider` in a `websearch` entry**

The `provider` field selects the search provider for the bundled web search connector in Claude Desktop on 3P. It belongs to a `managedMcpServers` entry (the managed key for MCP servers) whose `server` is `websearch`, and it is required there. The field is an enum with four allowed values: `brave`, `tavily`, `exa` and `custom`.

```json
{ "name": "web-search", "server": "websearch", "provider": "tavily" }
```